"It never touches a disk, so it must count as zero retention," argues a developer on a car-dealership chat team. He wants to stop resending the whole history on every turn and have Anthropic hold it instead.

He is describing message threads, enabled with `thread` on the Claude API's `/v1/messages` endpoint. His premise is correct: a thread's conversation, system prompt and tools are held in memory, encrypted under a server-managed key, and never written to durable storage. They are deleted no more than 1 hour after the thread's last use.

His conclusion is not. Message threads are marked "No" for zero data retention (Legacy ZDR and the beta Enterprise Frontier Safeguards, or EFS, ZDR) and "No" for HIPAA readiness. Under either ZDR form, some requests with `thread` are blocked with a `400` `thread_unsupported_request` error, and the full conversation must be sent without `thread`.